**I'm building a Q&A tool over our internal docs, and users keep asking "where did that come from?" Does the Claude API have anything built in for showing sources?**

Yes, the feature you want is called citations. Anthropic launched it in the Claude API on January 23, 2025, and it allows Claude to provide source attribution for information, which is the "where did that come from" that your users are asking about.

That same release also widened the kinds of documents that you can pass in. The Messages API gained support for two document types on that date: plain text documents and custom content documents. If your internal material is already plain text, the Messages API accepts it as a document in that form.